**Admin briefing: Skills, plugins, and the Plugins page on Team and Enterprise plans**

**What is arriving.** Anthropic's claude.com changelog reports that the Plugins page in Claude has started rolling out to Team plans. Enterprise organizations are scheduled to receive it in the coming weeks, after Team. The page gives members one location, on the web and in the desktop app, to find, add, and manage skills, connectors, and plugins.

**What changes for organizations with Skills off.** On both Team and Enterprise plans, plugins depend on the organization's Skills setting. If Skills are turned off for the organization, plugins are now blocked in the Claude desktop app too. That block reaches Cowork and the Code tab, both of which are part of the desktop app. Although the new page reaches the two plans at different times, the changelog states the blocking rule for both plans alike.

**Who has to act.** To keep plugins working, an owner of the organization turns on Skills in Organization settings. The changelog names the owner as the person who makes this change, and it points to a Help Center article for the exact steps.